**Listing a tenant's compliance activities in the Compliance API**

To retrieve a list of the compliance activities that belong to the authenticated tenant, a client of Anthropic's Compliance API sends this request:

```
GET /v1/compliance/activities
```

Anthropic's API reference names this operation "Query compliance activities" and places it on the Activities page. Its stated job is to "List compliance activities for the authenticated tenant."